A loop in a food-truck scheduling app fetches the status of its route-planning agent over and over, only so the team chat gets a message if the job is ever stopped. Almost every request reports no change.

Webhooks replace that loop. The route planner is a scheduled deployment in Claude Managed Agents (beta, header `managed-agents-2026-04-01`), which starts agent sessions on a cron schedule. Each lifecycle change on a deployment emits a webhook event, so an application can react to a paused, unpaused or archived deployment without polling. These events are listed under **Deployment events** among the supported webhook event types.

The developer can move the chat notification into a webhook handler and delete the status loop. The outcome of each scheduled run is also delivered by webhook, in a separate group named **Deployment run events**.